Beatriz, a support specialist, highlights an explanation in her fullscreen Claude Code conversation so she can paste it into a customer ticket. She needs a key that copies the highlight and another that drops it when she picks the wrong lines.

Both actions sit in the `Scroll` keybinding context, available when fullscreen rendering is enabled. `selection:copy` copies the selected text to the clipboard and defaults to Ctrl+Shift+C or Cmd+C. Since most terminals do not send the Command modifier, Ctrl+Shift+C is the one to try if Cmd+C goes unrecognized.

`selection:clear` clears the active text selection. It requires v2.1.234 or later and is unbound by default, so Beatriz gives it a key in `~/.claude/keybindings.json`, opened with `/keybindings`:

```json
{
  "bindings": [
    {
      "context": "Scroll",
      "bindings": { "meta+x": "selection:clear" }
    }
  ]
}
```